A checkout on a large repository can take a long time while a Code tab session's worktree is being set up. Claude Desktop v1.17377.1, released 2026-06-30, showed progress step by step during that setup and made it cancellable with a Stop button. For users who wanted to copy, paste or pass selected terminal text along as context, the release put Copy, Paste, and Attach selection as context in the Terminal pane's right-click menu.